**Review notes: three longer answers that the RAG judge accepted**

These notes cover the recorded end-to-end evaluation in the Claude Cookbook guide to Retrieval Augmented Generation (RAG), dated July 2, 2024. Claude 3 Haiku wrote the Generated Answers, and Claude 3.5 Sonnet graded each against a reference Correct Answer. In the cases reviewed here, the judge passed answers that kept every critical point of the reference and contradicted nothing, regardless of added detail.

*Rollout recommendations.* The reference listed seven items:

1. Retry logic for error handling
2. Thorough staging and testing
3. Load testing
4. Error handling and logging setup
5. A gradual rollout
6. Documentation and training
7. Monitoring and alerting

The generated text covered all seven and expanded them with more specific implementation details. The judge marked it correct.

*Learning prompt engineering with Claude.* Here the reference named two recommended methods, the GitHub prompting tutorial and the Google Sheets prompting tutorial. The generated text named both, calling the first "example-filled" and the second a "lighter weight version." The judge treated those phrases as descriptive additions that left the substance unchanged, and passed the answer.

*Authenticating with GCP.* The reference instruction was to run `gcloud auth application-default login`. The generated text reproduced that command exactly, then added context on using the SDK and sending requests. Because the extra context did not conflict with the authentication step, this answer was also marked correct.